# MCP releases page

The MCP releases page, at https://voting.modelcontextprotocol.io/p/releases, carries the exact milestone dates for each release of the Model Context Protocol specification. Release managers publish those dates at the start of planning for the release. The intervals that define the milestones, such as soft freeze at 2.5 months before release and hard freeze at 1 month before release, are measured in calendar months.